**Logging each tool before it runs in Claude Code**

A dim transcript line like `my-mod: Claude is about to use Bash`, appearing ahead of each tool run and starting with the plugin's name, comes from a mod hook that watches tool calls and alters nothing. The hook handles the `tool.call` event, writes the line with `$.ui.log`, and then lets the call continue exactly as it was. This pattern is called observing an event, and it relies on finishing with `return next(e)`, which hands the event to the next handler. In JavaScript:

```javascript
on('tool.call', async ($, e, next) => {
  $.ui.log('Claude is about to use ' + e.tool)
  return next(e)
})
```